**Q: I maintain a public repo. My instinct is to put only the PR number into the Claude Code Action prompt rather than pasting in the PR title and description. Am I being overly cautious?**

Your instinct matches the guidance. The custom automations documentation for Claude Code Action warns that titles, descriptions, comments and branch names can come from people without write access. It advises passing only numbers into the `prompt` input and letting Claude read the rest with its tools, especially in a public repository. In practice, that favors variables like `${{ github.event.pull_request.number }}` or `${{ github.event.issue.number }}` over ones like `${{ github.event.pull_request.title }}`, `${{ github.event.pull_request.body }}`, `${{ github.event.comment.body }}` or `${{ github.head_ref }}`.